**Q: `pagingEachItem()` vs. `getItems()` in the Anthropic PHP SDK. Which one for a dashboard widget showing one page of batches?**

Pick `getItems()`. It hands back the items on the current page and nothing beyond it, which matches a widget that shows a single page:

```php
$page = $client->beta->messages->batches->list(limit: 20);

foreach ($page->getItems() as $item) {
    echo $item->id, PHP_EOL;
}
```

`pagingEachItem()` does a bigger job. It walks through the items on the current page and on all later pages, and it makes additional network requests to get them. Save it for work that needs the complete list, such as an export:

```php
foreach ($page->pagingEachItem() as $item) {
    echo $item->id, PHP_EOL;
}
```

Both loops start from the same `$page` object, which here comes from the beta message batches list method.